Writing status messages for a city transit agency's transcript viewer, a developer has one catch-all string, "Something went wrong," for every case in which a desktop Claude conversation fails to load. The Compliance API's three local session endpoints (list, retrieve and messages, under `/v1/compliance/apps/sessions/local`, Claude Enterprise only) allow more precise wording.

A 404 whose message is `Local sessions are not available.` means local sessions are not available to the parent organization, and any of the three endpoints can return it. A 503 means session listings or captured content are temporarily unavailable, so "try again later" fits.

The third case produces no such error. New sessions and messages appear after a short processing delay, typically within minutes. A conversation that is absent right after it starts is not necessarily uncaptured, and the viewer can say "may still be processing."